Before a panel discussion, an event producer asks his Windows app to put the moderator first and the two speakers next for everyone watching. He needs to know which call comes first and whose account should run the app.

The Zoom plugin's guide to advanced video in the Zoom Meeting SDK for Windows gives two rules for `ISetVideoOrderHelper`, the helper that arranges gallery videos. `SetVideoOrderTransactionBegin()` must be called before any users are added; it opens the transaction and clears any previously prepared order. Also, only the host or co-host can set the video order for all participants, so the producer's app needs one of those roles.

```cpp
#if defined(WIN32)
SDKError err = orderHelper->SetVideoOrderTransactionBegin();
if (err != SDKERR_SUCCESS) return;

orderHelper->AddVideoToOrder(hostUserId, 0);
orderHelper->AddVideoToOrder(presenter1Id, 1);
orderHelper->AddVideoToOrder(presenter2Id, 2);

err = orderHelper->SetVideoOrderTransactionCommit();
#endif
```

The commit call finishes the transaction.